When a Google Cloud workload requests an identity token, it states whom the token is for, and that value appears in the decoded payload as `aud`. For Workload Identity Federation (WIF) to the Claude API, the request might be:

```bash
gcloud auth print-identity-token \
  --audiences="https://api.anthropic.com" \
  --include-email
```

Copying that exact string into the Anthropic federation rule makes the rule turn away tokens that were minted for a different consumer. The field that receives it is `audience`, inside the rule's `match` block:

```json
"audience": "https://api.anthropic.com"
```